**`anthropic_client` and lazy setup in the Ruby `MCPClient`**

`anthropic_client` is the private method that supplies the Anthropic Ruby SDK client in the Model Context Protocol (MCP) client tutorial for Ruby. With `||=`, it builds `Anthropic::Client` on first use and reuses it afterward. The key is read from `ENV["ANTHROPIC_API_KEY"]`, which the `dotenv` gem can load from a `.env` file. `MCPClient#initialize` itself only sets nil references.

```ruby
def initialize
  @mcp_client = nil
  @transport = nil
  @anthropic_client = nil
end

def anthropic_client
  @anthropic_client ||= Anthropic::Client.new(api_key: ENV["ANTHROPIC_API_KEY"])
end
```